Refusals and fallback pricing can be shown with Claude Opus 5.5 declining 20,000 uncached input tokens before any output, and Claude Opus 4.8 answering in 1,000 tokens. Assume equal input counts on both models, with prices in USD.

| Charge | Refusal not billed | Refusal billed |
| --- | --- | --- |
| Refusal input, $4 per million | $0 | $0.08 |
| Retry input, $5 per million | $0.10 | $0.10 |
| Retry output, $25 per million | $0.025 | $0.025 |
| Total | $0.125 | $0.205 |